No call from Claude's final stored response should be left without an answer when an application cuts slow work short on the Claude Messages API. Take a history whose last response calls `wait`, the tool Claude uses when it has nothing to do until an async result arrives, and the application was still holding that call. One message then settles both matters. It gives the slow call its `failed` result and replies to the open `tool_use` block, using `A result arrived.` when that block is a wait call.